Priya runs an online clothing shop with a chat assistant, and returning shoppers complain that they have to retype their size and budget on every visit. Memory in Claude Managed Agents, part of the public beta, fixes this. A memory store is a set of files that outlasts a session, and any new session that lists the same store in `resources` can read them.

```python
session_two = client.beta.sessions.create(
    agent={"type": "agent", "id": agent.id, "version": agent.version},
    environment_id=environment.id,
    resources=[memory_resource],  # same store, new session
)
```

In this Python SDK call, `memory_resource` is the store entry used for the first session. In the Claude Cookbook shopping example of April 24, 2026, whose default model was `claude-sonnet-4-6`, the returning customer asked only for a work bag. The agent read `/mnt/memory/shopper-preferences/` first and suggested vegan-leather, earth-tone bags under $200. The API may change before general availability.